**Q: Claude Code says "You've hit your weekly limit." I figured I'd just switch to a cheaper model with `/model` and carry on, but I'm still blocked. Why?**

That limit isn't tied to a model. "You've hit your weekly limit" and "You've hit your session limit" both refer to a seat-based usage window on a subscription plan, and every model draws from the same window. Changing models with `/model` therefore can't restore access. The message itself tells you when the window resets.

Switching helps only with the model-specific messages, "You've hit your Opus limit" and "You've hit your Sonnet limit". For a session or weekly limit, you can run `/usage-credits` to manage or request usage credits in the meantime.